Hannah, a freelance developer, is writing two Claude Code shortcuts. One should accept a whole sentence describing a problem. The other should point at one file. She is unsure whether both need the same placeholder.

The simple examples in the command-development skill of Anthropic's plugin-dev plugin use different placeholders for these cases. Slash commands that take a free-text description, such as `/quick-fix` and `/research`, use `$ARGUMENTS`:

```markdown
Quickly fix: $ARGUMENTS
```

```markdown
Research best practices for: $ARGUMENTS
```

These are run with multi-word input such as `/quick-fix typo in error message`. The `/explain` command instead uses `@$1`, which combines the first positional argument, `$1`, with the `@` file reference syntax:

```markdown
Explain @$1 in detail
```

It is run as `/explain src/utils/cache.ts`. Following these examples, Hannah writes `$ARGUMENTS` in her sentence-style shortcut and `@$1` in the one aimed at a file.